`_extract_xml_content` is a helper inside `evaluate_single_task` in the Claude Cookbook "Tool evaluation" notebook (September 10, 2025, Python, `claude-sonnet-4-6`). It pulls tagged text out of the agent's final output and is applied to the `response`, `summary` and `feedback` tags:

```python
def _extract_xml_content(text, tag):
    pattern = rf"<{tag}>(.*?)</{tag}>"
    matches = re.findall(pattern, text, re.DOTALL)
    return matches[-1].strip() if matches else None
```

It returns the last match with whitespace stripped, or `None` when the tag does not appear.